`OverloadedError` is raised by the Claude Python and TypeScript SDKs on status 529, when the API is temporarily overloaded, and `GatewayTimeoutError` is raised on status 504. `InternalServerError` takes in any 5xx, both of those included, so it comes last (`send_request` is your own function):

```python
try:
    send_request()
except anthropic.OverloadedError:
    ...  # 529
except anthropic.GatewayTimeoutError:
    ...  # 504
except anthropic.InternalServerError:
    ...  # 500 and other 5xx
```

C# names the three `AnthropicOverloadedException`, `AnthropicGatewayTimeoutException`, and `Anthropic5xxException`.